Error 1012 and error 1013 in the Zoom Cobrowse SDK form a pair, one for each of the SDK's two roles: 1012 is SESSION_CUSTOMER_COUNT_LIMIT and 1013 is SESSION_AGENT_COUNT_LIMIT. A developer who sees 1004 is looking at SESSION_COUNT_LIMIT, whose name mentions no role, and one who sees 1015 is looking at SESSION_DUPLICATE_USER. All four are session errors according to the zoom-cobrowse-sdk skill in the Zoom plugin for Claude.